**My Claude agent runs for ages and will outgrow the context window. Does the tool runner have anything automatic for that?**

It does: compaction at a token threshold. Once the conversation hits a token count, which you can set, the Claude API summarizes it. The SDK tool runner, a beta helper that executes tool calls and manages conversation state, then includes that summary in its later requests automatically, letting the task carry on past the context window.

You opt in by placing a `compact_20260112` entry in the `edits` array of the runner's `context_management` parameter and creating the runner with the `compact-2026-01-12` beta. If you'd prefer to pick the moment yourself, the runner's other option is compaction on demand.